**Access Transparency is on for our org. Which activity type should I look for, and is it logged per case or per view?**

Look for `anthropic_access`, and expect it per view. With Access Transparency enabled on Claude Platform, every time an Anthropic employee views your retained covered content, an `anthropic_access` activity is written to your Compliance API Activity Feed.

The recording is built into the tools themselves. Anthropic's internal tooling that can reach covered content is instrumented to emit an event whenever a view happens. Covered content here means prompt and response content sent through the Claude Messages API or Claude Code sessions, within the features and platforms that Access Transparency supports. A manual view of that content by an Anthropic reviewer therefore produces an event.